Nevis is listed in the Claude marketplace, where it describes itself as "the AI platform for wealth management." Its listing offers the Nevis MCP connector, a link between the two products that lets users work with Nevis from Claude. The page carries an "Add to Claude" button, and using the connector requires an active Nevis account.